**Action first, evidence underneath: six parts of a morning page**

A production meeting finds the items it must act on at the top of the page and the supporting evidence further down. Safety blocks open it, the freshness banner comes second and headline figures third. Today's actions follow, then the floor view, and finally the detail tables, collapsible though never dropped. This six-part sequence is the layout that the Claude for Manufacturing skill `daily-production-report` prescribes for its morning report.